Lucía, a graduate student in oceanography, writes analysis code on a MacBook and also on the lab's Linux workstation. She wants Anthropic's terminal coding assistant on both machines and would like a single procedure she can repeat.

For Claude Code, Anthropic's agentic coding tool, macOS and Linux share the same recommended installation command:

```bash
curl -fsSL https://claude.ai/install.sh | bash
```

The command uses `curl` to fetch the install script from `https://claude.ai/install.sh` and pipes it to `bash`, which runs it. The README of anthropics/claude-code labels this method "MacOS/Linux (Recommended)", so Lucía can run the identical line on her laptop and on the workstation. An npm installation is also listed, but it is deprecated. Once the install finishes on either machine, she navigates to her project directory and runs `claude`.